The Zoom plugin is a partner-built Claude plugin for planning, building and debugging Zoom integrations, kept in the anthropics/knowledge-work-plugins GitHub repository. Among its files is a reference titled "Authentication and Identifiers — Whiteboard MCP", where MCP stands for Model Context Protocol. That reference gives guidance for two Zoom Whiteboard MCP endpoints, one ending in `streamable` and the other in `sse`:

```text
https://mcp-us.zoom.us/mcp/whiteboard/streamable
https://mcp-us.zoom.us/mcp/whiteboard/sse
```